`environments().create`, reached through `client.beta()` in the Anthropic Java SDK, makes a new environment for Claude Managed Agents (beta). It takes an `EnvironmentCreateParams` holding a name and a config, and returns an object whose `id()` method yields an ID with the prefix `env_`. This example names the environment `my-dev-env`:

```java
var environment = client.beta().environments().create(EnvironmentCreateParams.builder()
    .name("my-dev-env")
    .config(BetaCloudConfigParams.builder()
        .networking(BetaLimitedNetworkParams.builder()
            .allowPackageManagers(true)
            .allowMcpServers(true)
            .build())
        .build())
    .build());
System.out.println("Environment ID: " + environment.id()); // env_...
```